# Decision guide: choosing an AWS platform for EFS customer traffic

A company that serves Claude to its own customers on AWS, and wants to offer them Enterprise Frontier Safeguards (EFS), has two AWS platforms to consider. EFS lets eligible customers use supported models while their safety data sits in a bucket that the company or the customer holds. Both AWS platforms offer EFS for customer traffic in beta through the Messages API, so the models that the product needs drive the choice.

**The product uses only Claude Fable 5.2, Claude Fable 5.1 or Claude Fable 5.** Either platform fits. Those three models are the whole EFS list for Amazon Bedrock (bedrock-runtime), and Claude Platform on AWS gives its coverage as "All models".

**The product uses an Opus, Sonnet or Haiku model.** Amazon Bedrock (bedrock-runtime) names no model from those families for EFS customer traffic. Claude Platform on AWS is the AWS option here, because its entry isn't limited to the three Fable models.

**The product can run outside AWS.** The Claude API and Claude Models on Google Cloud (Anthropic managed) are further candidates, also in beta on the Messages API. A product built on Haiku, for example, finds Claude Haiku 5.5 and Claude Haiku 4.5 supported on both.

The choice also affects onboarding. Picking Amazon Bedrock (bedrock-runtime) means starting from the Bedrock-specific setup steps, which cover applying for EFS and setting it up there. Claude Models on Google Cloud (Google managed) has its own starting steps in the same way.